To keep requests small, the author of an inventory chatbot wrote a helper that rebuilds Claude's last reply from only its function call, discarding the reasoning parts before sending the stock count back.

The helper breaks a Claude API requirement. During tool use with thinking, the `thinking` blocks of the last assistant message must be passed back. These are the content blocks that carry Claude's reasoning, and they return with the `tool_result`, the block holding the function's output. A block whose `thinking` field is empty still goes back.

The fix is to drop the filter and send the response's entire `content` array unchanged. In the Python SDK, with `response` as the previous reply and `tool_results` as the list of result blocks, the last two entries of `messages` are:

```python
{"role": "assistant", "content": response.content},
{"role": "user", "content": tool_results},
```